A logistics company's staff already sign in to Tomás's route-planning product through single sign-on. Their administrator now wants them connected to the product's Claude connector without clicking through consent screens, and Tomás has to decide which field identifies each dispatcher.

Enterprise Managed Auth, available on Claude Team and Enterprise plans, handles this with a signed JWT called an identity assertion, which Claude presents to his authorization server. When the customer's identity provider issued the assertion, the server finds the user by `iss` and `sub` together, among the members of the workspace (the customer's tenant) that the assertion resolved to.

This works because the Identity Assertion JWT Authorization Grant (ID-JAG) format requires `sub` to match the subject his product receives when that same user signs in through SSO. The rule does not apply to Claude-issued assertions, which are matched by `email`.